**Getting a desktop alert when Claude Code needs attention**

Ghostty, Warp, and other terminals that read OSC `777` can show a desktop alert from Claude Code using this Bash script:

```bash
#!/bin/bash
input=$(cat)
title="Claude Code"
body=$(jq -r '.message // "Needs your attention"' <<<"$input")
seq=$(printf '\033]777;notify;%s;%s\007' "$title" "$body")
jq -nc --arg seq "$seq" '{terminalSequence: $seq}'
```

Quotes, backslashes, and newlines in the message are escaped by `jq -nc --arg`. Setup comes first inside a multiplexer: tmux 3.3 or later needs the `allow-passthrough` option on, and GNU screen needs Claude Code's window showing. The script runs as a hook on the `Notification` event.